# Briefing: JS and WASM Assets in a Zoom Probe SDK Rollout

**Subject.** An upgrade of the Zoom Probe SDK involves JS (JavaScript) and WASM (WebAssembly) assets. The guidance summarized here comes from the Probe SDK versioning and compatibility reference in the partner-built Zoom plugin, part of Anthropic's knowledge-work-plugins repository on GitHub.

**The risks named.** Mismatches in runtime JS/WASM URL overrides appear on the plugin's list of Probe SDK compatibility risks. Next to them is a browser concern: the age of the browser support table relative to the browser versions that are current.

**Keeping versions together.** The plugin's safe upgrade checklist says that JS and WASM assets should be pinned to one and the same Probe SDK release. It also says to prevent mixed-version loading, the situation in which assets from different releases load together.

**Handling caches.** Updates to the JS/WASM files call for a cache-busting strategy, a way of making sure that new files are fetched instead of older cached copies. Either asset fingerprinting or versioned URLs can serve, as the checklist offers both.

**Last check.** The checklist closes with a confirmation step that has a deadline attached. A team should confirm the cache invalidation behavior of the CDN (content delivery network) and of browsers before rolling the upgrade out to production.